**Q: Our team prefers typing values straight into the management console. Do we have to build everything inside Claude Desktop first, or can we get a blank list of what's configurable?**

You can skip building a configuration in the app. Claude Desktop can export a configuration template, which lists the settings that your device management tool is able to set for the app. The template is empty by design: it contains no values. It's meant for exactly your workflow, where values are entered in a management console or profile editor. If you wanted a file with your organization's values already filled in, you would instead build the configuration in the app's configuration window and export that.